QuickDesign's UGC video pipeline, the QuickDesign skill's method for talking-avatar videos, tells the agent not to write camera-motion verbs in any prompt. The examples it gives are "slowly zooms in", "pulls back" and "static hold". Its reason is that Seedance 2.0, the model family behind the pipeline's default, produces natural micro-motion such as breathing, head turns and gestures on its own.